Rather than leave Claude Code's auto mode classifier to guess from content what is sensitive, you can tell it where such material lives and who may receive it. Name each bucket, database, or path containing credentials, personal data, regulated data, confidential business data, or comparable material, and add the audiences allowed for that location's data. The classifier then protects those places. This information belongs in the Sensitive data locations & audiences entry of `autoMode.environment`.